In a hurry to fix a failing build, a junior developer dismissed a Claude Code prompt titled **Autocompact now defaults to 400k tokens** without reading it, and now she worries about what she agreed to. Closing that one-time prompt changes no setting. Her saved sizes are untouched, and models on `auto` compact near 400K tokens. `auto` is the default auto-compact window that Anthropic tunes per model, and it is 400K on current native 1M models such as Haiku 5.5 and Sonnet 5 and later. She doesn't need the prompt back to decide. For the model she is using, this command gives her the full window:

```text
/autocompact 1M
```

Running `/autocompact auto` instead puts that model on the tuned window. The same two commands change an earlier **Apply** or **Keep** answer.